# Design note: why MCP SEP-2322 proposed `tasks/input_response`

Model Context Protocol proposal SEP-2322 (Multi Round-Trip Requests, or MRTR, created 2026-02-03) describes how a persistent tool running as a Task obtains input from the client. The proposal is a Final, historical record, and authoritative requirements are in the current MCP specification.

**Constraint.** Tasks are likely longer running, stateful and more costly to compute. For that reason, a request for more information leaves the original operation, such as the tool call, alive, and the server resumes it when the input is provided.

**Asking.** To align with MRTR semantics, the server puts its `InputRequests` object in the reply to `tasks/result`, so that request and reply share one JSON-RPC `id`:

```json
{
  "id": 3,
  "jsonrpc": "2.0",
  "result": {
    "resultType": "input_required",
    "inputRequests": {
      "echo_input": {
        "method": "elicitation/create",
        "params": {
          "mode": "form",
          "message": "Please provide the input string to echo back",
          "requestedSchema": {
            "type": "object",
            "properties": { "input": { "type": "string" } },
            "required": ["input"]
          }
        }
      }
    }
  },
  "_meta": {
    "io.modelcontextprotocol/related-task": {
      "taskId": "echo_dc792e24-01b5-4c0a-abcb-0559848ca3c5"
    }
  }
}
```

The `inputRequests` map is keyed by name, and `_meta` ties the message to its task.

**Answering.** The client's `InputResponses` object travels as a new client request with a new `id`, which is why it needs a method name of its own. The SEP proposed `tasks/input_response`:

```json
{
  "jsonrpc": "2.0",
  "id": 4,
  "method": "tasks/input_response",
  "params": {
    "inputResponses": {
      "echo_input": {
        "action": "accept",
        "content": { "input": "Hello World!" }
      }
    },
    "_meta": {
      "io.modelcontextprotocol/related-task": {
        "taskId": "echo_dc792e24-01b5-4c0a-abcb-0559848ca3c5"
      }
    }
  }
}
```

The answer reuses the key `echo_input` from the input request, and the `_meta` inside `params` identifies the task.